**Relative Scale in ASSESSMENT.md**

Relative Scale is one part of the `ASSESSMENT.md` file that the code-modernization plugin's modernize-assess command produces. It reports two figures for ranking the assessed system against other systems: the COCOMO index and KSLOC (thousands of source lines of code). Claude is instructed to state plainly there that the index is not a timeline or a cost. It must also print no person-months, schedule, cost or date alongside those figures.